**Claude Opus 4.6 and Firefox security**

Claude Opus 4.6 found 22 vulnerabilities in Firefox over two weeks, according to Anthropic's article "Partnering with Mozilla to improve Firefox's security," dated March 6, 2026. Of those 22 vulnerabilities, 14 were rated high-severity. Anthropic reported that the findings came with proofs-of-concept and with candidate patches for Mozilla, its partner in the work on Firefox.